`monta-api` is one of four skills in the Monta plugin for Claude. It holds core knowledge for working with the Monta API through the Monta MCP tools, which the plugin reaches via Monta's hosted MCP server. The skill is meant to be used whenever a user asks about Monta, EV charge points, chargers, charging sessions, sites, teams, wallets or price groups.